In-place uplift modernization means bumping versions on the same stack in a live codebase while development continues. Anthropic's forward deployed engineers, writing in "How to prepare for AI-driven code modernization projects," report three practices they have seen work for it. The codebase is split into logical partitions from the leaves inward. One partition at a time is frozen and modernized. CI/CD is gated so that new commits cannot undo a partition once it has been modernized.